Retrieval Augmented Generation (RAG) is a technique for building applications on the Claude API when a document is too big to fit into a single prompt. Rather than sending the full text to Claude, a RAG application breaks the document into chunks, which are smaller pieces of its text. When a question needs answering, the prompt includes only the pieces that are most relevant to that question.